An incident that looks abandoned, because it was fixed and never closed or because it was genuinely dropped, still counts as open in Anthropic's On-Call Kit. The state for it is `stale`, which works as an alarm that nobody is watching and does not close anything. Its partner in the open pair is `active`. Closed incidents are split in two and kept distinct: `mitigated` when the fix is in but watching continues, and `resolved` when the work is done. These four states are defined in the kit's policy template, ONCALL.md.